**Design note: choosing optional members for a form-testing agent**

Our agent tests a web form through Claude's browser use tool on the Messages API. The `browser_toolset_20260801` toolset runs in our own browser and is not currently available in Claude Managed Agents. Four of its members are disabled by default, and this note records which ones we enable.

**Ordinary fields need no optional member.** `form_input` is on by default and sets a value directly on a `RefTarget`, meaning a referenced element. Its `value` may be a `string`, `number` or `boolean`. Checkboxes take a `boolean`, and selects take an option's value or visible text.

**`file_upload`: enabled.** The form has an attachment field, and this member sets the files on a referenced file-input element. Files come from `paths` on our executor's filesystem, from `document_ids` that our application has staged, or from both. A call with neither is invalid, and our executor checks for that.

**`read_console` and `read_network`: enabled.** After a failed submission, the console member supplies the tab's log, warning and error lines. The network member lists requests with method, URL, status, MIME type and timing. Each returns one line per entry, covering the period since its last read.

**`javascript_exec`: left disabled.** It would run `text` as JavaScript in the page context and return the last expression's value as text. No test needs that, and this member, like `file_upload`, should stay off unless needed.

```json
{
  "type": "browser_toolset_20260801",
  "configs": {
    "file_upload": { "enabled": true },
    "read_console": { "enabled": true },
    "read_network": { "enabled": true }
  }
}
```

Members omitted from `configs` keep their defaults. A call that names a disabled member is still possible, so our executor answers it with an error result.